NTM multiples, meaning forward multiples based on the next twelve months, are mandatory in the Trading Comps table of S&P Global's Investment Banking / M&A tear sheet whenever the data tools return them. The rule comes from the IB/M&A reference of the tear-sheet skill in the anthropics/financial-services repository on GitHub. That reference describes a table with only trailing multiples, when forward data exists, as "a significant gap." Its stated reason is that bankers price deals on forward earnings.